An agent version in Claude Managed Agents is an immutable state of an agent, the persisted object that holds the model, system prompt, tools, MCP servers and skills. Versions are sequential integers, and the first is 1. Each update sent to `POST /v1/agents/{id}` that alters the agent adds the next number in the sequence. The exception is an update that leaves the agent exactly as it was: no number is added, and the response carries the version that was already current.